**Computer use and auto mode in Claude Code 2.1.336**

Computer use on macOS was updated to newer safety rules in Claude Code 2.1.336. Two effects follow from those rules: more clicks are refused, and some apps are view only. Auto mode, a Claude Code mode that reviews actions, changed in the same version so that it reviews more Bash and PowerShell commands than it did before.